**How to get a credential for the legacy Usage and Cost API**

The Usage and Cost API reports historical Claude API usage and cost for Claude Console organizations. It is a legacy API whose endpoints are part of the Admin API, so every call needs Admin API credentials.

1. Confirm which organization you will use. The Admin API isn't available to organizations on the claude.ai Team plan. If your company has a Claude Console organization, you can use the Admin API with that organization.
2. Set up an organization if you have an individual Claude Console account. Such an account can't create an Admin API key until it sets up an organization on the Organization settings page, `platform.claude.com/settings/organization`.
3. Pick one accepted credential: a Console Admin API key (`sk-ant-admin01-...`), an access token with the `org:admin` scope, or a personal or service account key scoped to the organization.
4. Check the scope of the key. A key scoped to a single workspace, including a workspace key, doesn't work. A personal or service account key carries the permissions of its user or service account.
5. Send a request. This cURL call uses an Admin API key to fetch seven days of usage in daily buckets:

```bash
curl "https://api.anthropic.com/v1/organizations/usage_report/messages?\
starting_at=2025-01-08T00:00:00Z&\
ending_at=2025-01-15T00:00:00Z&\
bucket_width=1d" \
  -H "anthropic-version: 2026-10-21" \
  -H "x-api-key: $ANTHROPIC_ADMIN_KEY"
```